A developer whose client sets beta headers by hand adds memory to a Claude Managed Agents integration, appends one more beta to the list, and gets a `400` from the memory store endpoints. That outcome applies on the Claude API, Claude Platform on AWS and Claude Models on Google Cloud (Anthropic managed), and the cause is two betas on one call. The remedy is a swap: on memory store calls, drop `managed-agents-2026-04-01` and send `agent-memory-2026-07-22` in its place. Session endpoints, and memory store requests on Amazon Bedrock, stay on `managed-agents-2026-04-01`.